If a key fails Anthropic's check after you click **Verify** while setting up customer-managed encryption keys (CMEK), one cause is a missing link between the key and your organization. On Claude Enterprise the equivalent button is **Add**. The link is a value carried by the key in a tag, a label, or a key policy condition, whichever your key management service calls for. That value is your Anthropic organization ID, except on Claude Platform on AWS, where your AWS account appears in the key policy in its place.